A user on a Claude Team or Enterprise plan who asks for pictures does not have the prompt forwarded to the image provider. In place of the prompt, the provider gets a generic search request that Claude produces from the query, plus anonymized click data whenever the user follows a URL tied to one of the images. That provider is Bing Image Search.